**Q: I step away during long Claude Code runs, and the Fable usage-credits confirmation keeps closing before I return. Can I make it wait longer, or avoid it?**

Both are possible. To get more time, set `dialogExpiry` to a longer value, or set it to `"never"`.

To avoid the usage-credits question, switch to a model that doesn't bill usage credits:

```text
/model
```

The prompt in question is the mid-session consent prompt that asks you to confirm continuing on Fable with usage credits. When it is dismissed or closes unanswered, Claude Code can end the turn with a message such as `Fable 5.1 now uses usage credits · the prompt to confirm went unanswered · nothing was sent`. To stay on Fable after that, send another prompt where the session runs and answer the consent prompt when it reappears.